A fantasy football advisor on Claude Haiku 4.5 fetches player statistics, recommends a lineup, and then gets a follow-up: "What if my quarterback is injured?" The developer wants to know what occupies the model's working space at this moment.

This follow-up is a new `user` turn outside the tool use cycle, so Claude Haiku 4.5, with thinking enabled, generates a new thinking block and continues from there. Because the Claude API strips previous thinking blocks on this model, the reasoning behind the earlier statistics request stops counting toward the context window. Everything else from before still counts: the tools configuration, the first question, Claude's text, the tool use request, the tool result and the lineup recommendation. The fresh thinking block in the current `assistant` turn counts as well. On a model that keeps previous thinking blocks, such as Claude Sonnet 4.6, the earlier reasoning would stay unless cleared.